A product designer who codes on the side wonders whether his AI coding tool can be made to act differently or to show an interface of its own, and he wants examples of add-ons that do so.

In the GitHub repository anthropics/claude-code-playground, such add-ons are called mods. The README defines mods as "plugins that change what Claude Code does or draw their own UI." They live in this directory, with one folder per mod:

```
claude-code/mods/
```

To try one, the designer opens that mod's folder and follows the "Run it" section of its README, as with any entry in the repository. The Anthropic DevRel team maintains the playground, which is not an official Anthropic product, and gives no guarantee that an entry still works.